The `{item.CustomID}:` prefix opens every console line in Anthropic's C# example for the Claude Message Batches API. `CustomID` is the label given to a request when the batch was created, such as `"req-1"`. Since `ResultsStreaming` in the Anthropic C# SDK guarantees no order, the prefix is what ties a printed line to its request. Both the success branch and the error branch use it:

```csharp
// succeeded result
Console.WriteLine($"{item.CustomID}: {text.Text}");

// errored result
Console.WriteLine($"{item.CustomID}: {failed.Error.Error.Type.Raw()}");
```